**Migration checklist: converting a Claude Messages API call into a batch request (TypeScript)**

Suppose a nightly script translates product descriptions by calling the Claude Messages API once per item. Nobody waits on the output, so the work suits the Message Batches API (`POST /v1/messages/batches`), which handles Messages API requests asynchronously and bills them at 50% of standard prices. The halving covers all token usage. Work through these steps in order.

1. **Remove what batches reject.** A batched request cannot set `stream`, `speed` or `fallbacks`, and it cannot set `max_tokens: 0`. Async tools are also unavailable, which rules out the wait tool and a `status` on a `tool_result`.
2. **Keep the rest.** Most Messages API features carry over, including vision, tools and caching.
3. **Wrap each call.** The model, token limit and messages move inside a `params` object.
4. **Label each call.** Beside `params` goes a `custom_id`, an identifier you choose. It comes back on the matching result as `result.custom_id`, which tells you which request the result belongs to. A product SKU makes a convenient label here.
5. **Submit the list** with the `@anthropic-ai/sdk` package:

```typescript
import Anthropic from "@anthropic-ai/sdk";

const client = new Anthropic();

const messageBatch = await client.messages.batches.create({
  requests: [
    {
      custom_id: "sku-4410",
      params: {
        model: "claude-opus-5-6",
        max_tokens: 16000,
        messages: [
          { role: "user", content: "Translate into German: Waterproof hiking boot" },
        ],
      },
    },
  ],
});

console.log(messageBatch.id, messageBatch.processing_status);
```

6. **Change what the script expects back.** The `create` call returns a batch object with an `id` and a `processing_status`, not the translations. Store the `id`, because the later calls that check on the batch and read its results take it as their argument.